**Showing Claude an uploaded chart from Ruby**

Imagine a chart image uploaded with `client.files.upload` (Anthropic Ruby SDK 1.64.0 or later, no beta header) and held in `file`. To ask about it, keep the Claude Files API source `{ type: "file", file_id: file.id }` exactly as for a document, and switch the block type:

```ruby
message = client.messages.create(
  model: :"claude-opus-5-6",
  max_tokens: 16000,
  messages: [{
    role: "user",
    content: [
      { type: "image", source: { type: "file", file_id: file.id } },
      { type: "text", text: "Describe this chart." }
    ]
  }]
)
```

Pictures take `type: "image"` where PDFs take `type: "document"`.